Different cost problems with Claude's reasoning on the Claude API call for different tools. For too much new thinking, lower the effort level. For earlier thinking billed again as input, use prompt caching to pay the cache read rate or thinking block clearing to remove the blocks. For a long agent task, set a task budget, which Claude treats as a target and which enforces no cap. For a guaranteed ceiling on one request's thinking plus text, the only option among these is `max_tokens`.